**Improving working code without breaking its tests**

Once a sample authentication system passes its tests, the next move is to strengthen it while keeping those tests valid. The example prompt asks Claude Code to look for security improvements, put rate limiting on login attempts and enhance error handling, and it ends with the instruction "Maintain all existing test compatibility". In Anthropic's guide "Scaling agentic coding across your organization", this refactor-and-enhance stage is Step 5 of the test-driven development example.